At a freight company, a Java service needs to turn terse driver notes into readable delay notices for customers. The engineer began by gluing a JSON request body together from strings, and a quotation mark in one note broke it.

The Anthropic Java SDK describes a call to Claude's Messages API with a typed builder, so he doesn't have to write the body by hand. `MessageCreateParams.builder()` starts the parameters. `model` selects Claude Opus 5.6 through the constant `Model.CLAUDE_OPUS_5_6`, `maxTokens` takes the value 1000 here, and `addUserMessage` supplies the user's text. After `build()`, the parameters go to `client.messages().create(params)`, which returns a `Message`.

```java
var client = AnthropicOkHttpClient.fromEnv();

var params = MessageCreateParams.builder()
    .model(Model.CLAUDE_OPUS_5_6)
    .maxTokens(1000)
    .addUserMessage("Rewrite as a customer notice: truck late, bridge shut, arriving Friday.")
    .build();

Message message = client.messages().create(params);
```